**Explaining permission prompts and changing the example line**

A user tired of the "Try …" examples in Claude Code's empty prompt can turn them off with the "Example prompts" switch in `/plugin`. A mod, the extension code in a plugin, can set that dim line through the `Placeholder` render site. To add an explanation above a tool's permission prompt, a mod draws at the render site called `Ask`. The switch and both sites came with version 2.1.333, November 30, 2026.